**We already restrict outbound network access for our Team org. Does Cowork follow those rules for everything it does online?**

For some things, but not all. Claude Cowork honors your organization's current network egress permissions, meaning its rules for outbound network access. Check those settings before you enable Cowork: they're in **Organization settings > Capabilities**, under **Code execution**.

Several routes sit outside them. The web fetch tool, the web search tool, and MCPs (Claude in Chrome included) aren't subject to egress permissions. Team and Enterprise owners have separate switches for turning off web search and Claude in Chrome.